**Who caused this request?**

That question decides whether a customer may be charged. When the customer or one of their users triggered the Claude usage in your product, you can bill it to their organization. When it arose from your evaluations, your testing, or a job for a different customer, you can't. Nothing in the Claude API verifies the answer, which makes getting it right your responsibility. The obligation comes with Linked billing, the beta Claude Platform OAuth feature for charging requests to a linked customer's Claude organization.